`user_profile_id` identifies the customer in a Claude Platform OAuth (beta) pushed authorization request (PAR). Its value is the ID of a user profile that lives in the app owner's organization, represents the customer, and has not been archived. It is sent with two fixed settings:

```
connection_type=organization_shared
connection_auth_target=platform
```

The first means an administrator approves the connection for a whole organization. The second means the connection's requests route to the owner of the OAuth app.